# `CLAUDE_CODE_OAUTH_TOKEN` before Claude Code v2.1.225

`CLAUDE_CODE_OAUTH_TOKEN`, the environment variable that holds a long-lived authentication token, wasn't always left alone in Claude Code versions before v2.1.225. Claude Code could replace its value mid-session with the short-lived access token from a stored login. Once that substitute token expired, the session failed with 401 errors again. From v2.1.225, Claude Code keeps sending the value the user set, even after a request fails with a 401.